The fastest way to start receiving media from Zoom Realtime Media Streams (RTMS) is the SDK quickstart, which is the recommended option; Zoom provides SDK references for both JavaScript and Python. Developers who want full protocol control without the SDK can use manual WebSocket instead. These two guides sit between a first step on the two-phase WebSocket connection architecture and a last step on media types in the newcomer path of the partner-built Zoom plugin's `zoom-rtms` skill.